**Q: Claude stopped responding and says "5-hour limit reached - resets" followed by a time. What now?**

That message means you have hit your plan's usage limit for the current five-hour session. It normally follows an earlier warning, "Approaching 5-hour limit.", which Claude shows as you get close. Unlike the warning, "5-hour limit reached - resets [time]" is a blocking error, and the time at the end is when you can use Claude again. Paid users who have usage credits enabled in Usage settings see a different message instead: "5-hour limit resets [time] - continuing with usage credits."